**Comparison: Zoom webinar scopes and Zoom Phone Accounts and Alerts scopes**

The Zoom plugin in Anthropic's knowledge-work-plugins repository includes a granular-scopes reference that lists, for each Zoom API endpoint, its granular OAuth scopes, which are colon-separated permission strings. Webinar endpoints and the Zoom Phone Accounts and Alerts endpoints differ in several ways.

| Aspect | Webinars | Zoom Phone Accounts and Alerts |
|---|---|---|
| Prefix | `webinar:` | `phone:` |
| Unsuffixed base scope | Listed for most endpoints | Not listed |
| Suffixed variants | `:admin`, and usually `:master` | `:admin` and `:master` |
| Word for changing a record | `update` | `patch` for alert settings |

Webinar scopes follow `webinar:<action>:<resource>`, with read, write, update or delete as the action. A typical endpoint has three variants, as Get a webinar registrant does with `webinar:read:registrant`, `webinar:read:registrant:admin` and `webinar:read:registrant:master`. Some webinar endpoints stop at two. List Q&As of a past webinar (`webinar:read:past_qa`), List webinar participants (`webinar:read:list_past_participants`) and Delete a live webinar message (`webinar:delete:live_webinar_chat_message`) each have a base and an `:admin` scope but no `:master` variant.

The Zoom Phone Accounts and Alerts tables also offer two choices per endpoint, but a different pair: `:admin` and `:master`, with the base scope absent. List an account's Zoom Phone settings, for example, uses `phone:read:list_account_settings:admin` or `phone:read:list_account_settings:master`.

The action vocabulary diverges at one point. According to the reference, Update an alert setting takes the word `patch` instead of `update`, which gives `phone:patch:alert_setting:admin` or `phone:patch:alert_setting:master`.